`search_result` blocks in the Claude API normally produce automatic citations to a developer's content when citations are enabled, but the requested output format matters. If the prompt asks for only JSON, the response might contain few or no citations. The caveat covers the models that support search results, `claude-opus-5` among them. Structured data with a citation for each value has its own approach, called "Get structured data with citations".